**Our insurance agent's system prompt carries a huge policy manual that only matters on some claims. Is there a way to stop paying for it on every Claude API call?**

Move the manual out of the system prompt and put it behind a custom lookup tool. The Claude Cookbook's claims agent did this with an underwriting manual of about 11K tokens. It defined a `read_manual` tool, described as "Look up a section of the underwriting manual," with a `section` input that takes a section number or heading such as '4.2' or 'Exclusions'. The shortened system prompt tells Claude to consult `read_manual` when it needs a specific rule, so only the relevant section enters the context.

The saving has a price: each time the manual is needed, the agent spends a tool turn fetching it.